**`inline-tools-2026-09-15` and the `mcp-client` header on later turns**

`inline-tools-2026-09-15` and the `mcp-client` header (`mcp-client-2026-09-15` or `mcp-client-2026-11-21`) are required beyond the request that first adds an MCP connector server to a Claude Messages API conversation. Keep sending both on each follow-up, and return the previous assistant message exactly as received. That message contains the `mcp_tool_listing` block, the record of the tools fetched from the server. The API reads the tool list from that block and does not query the server for it again. This behavior is part of the beta.